**The ADF `mention` node and `renderedFields`**

The `mention` node in Atlassian Document Format (ADF), the JSON format of Jira Cloud descriptions and comments, tags a user by placing their `accountId` in `attrs.id`:

```json
{"type":"mention","attrs":{"id":"<accountId>"}}
```

For reading rather than writing, the jira-api skill in Anthropic's claude-tag-plugins repository offers two routes to human-legible text. Requesting `expand=renderedFields` returns HTML, and the other option is to walk the ADF tree and concatenate its `text` nodes.